**I'm fairly sure my machine got the Cloud gateway requirement by mistake, because my team isn't supposed to use it. Who can turn it off in Claude Code?**

The administrator who manages the machine is the person to ask. The requirement to sign in through the Claude apps gateway (shown in Claude Code as the "Cloud gateway") lives in the machine's managed settings. Request that the administrator remove two settings: `forceLoginMethod` and `forceLoginGatewayUrl`.

Name both in your request, because either one triggers the requirement by itself: `forceLoginMethod` set to `"gateway"`, or `forceLoginGatewayUrl` being set. While the policy remains, sessions need the gateway sign-in through `/login` unless you select a cloud provider with a variable such as `CLAUDE_CODE_USE_BEDROCK`.